An engineering manager at a medical-scheduling startup finishes each automated news summary with the same complaint: she still cannot tell whether her team should do anything differently, or whose writing deserves attention.

The digest format in the Field monitor quickstart for Claude Managed Agents answers both questions. Posts are grouped into clusters by theme, and every cluster has three parts: a one-paragraph synthesis, the 2-3 strongest sources, and a "so what" line. That last line says whether the finding changes how a builder should work today or is lab-only.

People are covered in a separate list, the "who to follow" delta. It names those whose posts drove the most discussion during the lookback window, judged by HN points, citations and RT velocity. She can scan the "so what" lines for action items and use the list to update her reading.